A bookstore chain's recommendation-email system is getting a rewritten Claude agent, and the existing deployments must survive the switch. The engineer asks for the exact order of operations in Terraform.

The Anthropic Terraform provider needs two applies here, because destroying or replacing an agent permanently archives its deployments, with no warning in the plan.

For the first apply:

1. Write a resource block for the new agent.
2. Change every deployment's `agent` argument to refer to it, and update `version` wherever that argument sets one.
3. Set `deletion_protection = false` on the old agent, then apply.

The second apply waits until the first has succeeded. Delete the old agent's resource block and apply again. Folding both into one apply fails to keep the deployments, since Terraform's default is to destroy the old agent first.